Complex, context-sensitive tasks called for a model that paired speed with cost-effective pricing, in Anthropic's customer story about the Perplexity answer engine. Anthropic pointed to a model that ran 2x faster than Claude 3 Opus while offering similar intelligence, and called it ideal for such work. That model was Claude 3.5 Sonnet, which Perplexity made available to its paid users.